To find out whether a page can rely on SharedArrayBuffer for Zoom HD video, two failure conditions need ruling out. If `typeof SharedArrayBuffer === 'undefined'` holds, HD features are limited. If `!crossOriginIsolated` holds, the page is not cross-origin isolated and SharedArrayBuffer may not work. The partner-built Zoom plugin for Claude combines both tests in its HD video resolution guide, in a function named `checkSABSupport()` that returns `true` only when neither condition is met.